`tool_result` is the role for a tool's output in a trace file, the JSON transcript saved for each case of a Claude app eval built with the claude-api skill. The output is a turn of its own that follows the `tool_call` turn:

```json
{"role": "tool_result", "content": "{\"price\": 187.42}"}
```

The value of `content` is a string. In this example the tool returned JSON with a price of 187.42, so the inner quotation marks are escaped.